**What branches should error handling cover around a user profile delete on Claude Platform?**

Plan for three outcomes of `DELETE /v1/user_profiles/{id}` besides success.

A server error means you retry. A `404` on that retry isn't a failure: it tells you the first delete went through, so record the user profile as deleted.

A `400` needs its message read. One cause is that the user profile is still attached to a workspace that isn't archived, and the API refuses the delete until you archive it, a step that can't be undone. The message can also give a time to wait before you retry.

Success is a response that repeats the ID with `"type": "user_profile_deleted"`.